The `claude-cli://` handler is what lets a machine open Claude Code deep links, the URLs that launch Claude Code in a new terminal window. Claude Code registers this handler itself, but one step has to come first on each machine: the user sends a prompt in an interactive Claude Code session there. Deep links can open on that computer after the registration has happened.